**Seeing how people use Claude Code, and not only what it costs**

An administrator of a Claude Console organization may want each user's Claude Code activity next to a cost figure. The cost endpoint of the Usage and Cost Analytics API (beta) covers the money side when filtered to `claude_code` and grouped by `actor`. Activity per user, together with an estimated cost, comes from a second source open to Claude Console organizations: the Claude Code Analytics API.